Turning on Claude in Chrome, Claude Design, Claude Science, Claude for Microsoft 365, or Computer access doesn't make it suitable for protected health information (PHI) in a Claude Enterprise organization. Nor does enabling plugins, desktop extensions, Ask your org, new artifacts, connectors, MCP servers, or the GitHub integration. External websites and network access from cloud sessions or code execution are in the same group, as is every beta or research preview feature without a covered mark. The unified HIPAA configuration makes these available while leaving them outside the Business Associate Agreement (BAA).